The follow-up request in a Claude API bash tool exchange carries the whole conversation so far and still declares the tool. In Python:

```python
response = client.messages.create(
    model="claude-opus-5-6",
    max_tokens=1024,
    tools=[{"type": "bash_20250124", "name": "bash"}],
    messages=[
        {"role": "user", "content": "List all Python files in the current directory."},
        {
            "role": "assistant",
            "content": [
                {
                    "type": "tool_use",
                    "id": "toolu_01A09q90qw90lq917835lq9",
                    "name": "bash",
                    "input": {"command": "ls *.py"},
                }
            ],
        },
        {
            "role": "user",
            "content": [
                {
                    "type": "tool_result",
                    "tool_use_id": "toolu_01A09q90qw90lq917835lq9",
                    "content": "analysis.py\nprocess_data.py\n",
                }
            ],
        },
    ],
)
```

Three messages are present: the original request, the assistant's `tool_use` block and the result. The `tool_use_id` copies the `id` of the call, while `content` holds what the command printed.